Fatima selects a saved Claude Code conversation through `/resume` in Claude Desktop, but the session on her Linux host never starts. Her laptop's configuration points straight at Amazon Bedrock, so she asks the infrastructure team to look at the server.

They find the cause in the corporate launcher, the program on the host that starts Claude Code. It sets `ANTHROPIC_BEDROCK_BASE_URL` to the company's gateway. A launcher used for `/resume` must send requests straight to Amazon Bedrock, and a resumed session doesn't start if the launcher points them at a proxy or gateway. That variable is one example of how the redirect can happen. The team removes the gateway address from the launcher. The device has a matching rule: a proxy or gateway in `inferenceBedrockBaseUrl` hides `/resume`.